Tomás built a question-answering tool on the Claude API for his company's annual report. To pick passages, his code looks for words that the question and the passage share. When a manager asks, "How many bugs did engineers fix this year?", the code returns a medical research passage that happens to use the word "bug" for a virus.

His word matching is keyword-based search, which looks for exact word matches. The most common approach for finding relevant chunks (pieces of a document) in a RAG (retrieval-augmented generation) pipeline is semantic search. It uses text embeddings, which are numerical representations of meaning, to understand the meaning and context of both the user's question and each text chunk. Tomás generates an embedding for the question and one for every chunk, then compares them. Anthropic doesn't currently provide embedding generation, and VoyageAI is the recommended provider.